Claude Mythos 5 is offered on five platforms, in every case only to organizations verified through Anthropic's verification programs:

- Claude API
- Amazon Bedrock
- Microsoft Foundry
- Claude Models on Google Cloud (Google managed)
- Claude Models on Google Cloud (Anthropic managed)

Google Cloud accounts for two of the five entries, one managed by Google and one managed by Anthropic.